**Keeping a self-defined tool setup free of beta features on Google Cloud**

To avoid beta features while giving Claude tools of your own, leave out the MCP connector, the client-side MCP helpers, the tool runner and its compaction helper, because those four are in beta. What remains is broad: strict tool use, fine-grained tool streaming, the tool search tool, programmatic tool calling, and both parallel and forced tool use. Tools you define yourself, synchronous or async, fall under the feature named custom tools, which Claude Models on Google Cloud (Anthropic managed) supports as part of the Messages API.